**A malformed date just killed my whole agent process halfway through a Claude conversation. What is supposed to happen there?**

The failure should become a message to Claude rather than a crash. Tools fail routinely: a date can't be parsed, or a calendar API refuses an event because the guest list is too long. In a loop that you write yourself against the Claude API, catch the error and answer the call with a `tool_result` block (the block that carries a tool's output back to Claude). Put the error message in it and set `is_error: true`. In Python:

```python
{
    "type": "tool_result",
    "tool_use_id": block.id,
    "content": str(exc),
    "is_error": True,
}
```

Here `block` is the `tool_use` block whose call failed, and `exc` is the caught exception.